**A grades 6–8 ELA lesson, phase by phase**

The `k12-lesson-plan-creation` skill in Anthropic's `anthropics/k12-teacher-skills` repository calls the grades 6–8 band of English language arts (ELA) "Literary and Rhetorical Analysis". Its typical lesson runs in the order below and is scaled to what the teacher asks for.

1. **Launch.** A compelling question opens the period. Students answer it in a brief quick-write that they do not share and will revisit at the end.
2. **Close Reading.** Students annotate through an assigned analytical lens: claim development, craft moves, or evidence for the central idea. Partners then compare annotations.
3. **Structured Discussion.** Think-Write-Pair-Share leads into a whole-class discussion that moves from literal comprehension to analysis. A fishbowl or Socratic Seminar is the format for grade 8 or for strong groups. The debrief covers the quality of the discussion, not just its content.
4. **Vocabulary & Craft.** The class takes up 1–2 Tier 2 words and one craft focus. Identifying the craft element is not enough; students analyze its effect.
5. **Writing Task.** The response is claim + evidence + reasoning. The structure is modeled in grades 6–7, and a counterclaim is included by grade 8.
6. **Formative Check.** Students return to the Launch quick-write and consider how their thinking has changed and what evidence they would cite now.

Three non-negotiables apply across these phases. The work is analysis rather than summary, so the task requires an arguable claim that the text must be cited to support. A literary text is paired with an informational source where possible. Argument includes a counterclaim by grade 8.